Once `caching` is present on a Claude API advisor tool definition (beta), every call to the advisor writes a cache entry at the configured TTL (time to live). The advisor is the higher-intelligence model that guides the executor model. Subsequent advisor calls in the same conversation then read the stable prefix of the advisor's prompt. Under the definition below, each call writes its entry with a one-hour TTL:

```json
{"type": "advisor_20260301", "name": "advisor", "model": "claude-opus-5-5", "caching": {"type": "ephemeral", "ttl": "1h"}}
```